Three account managers start a group direct message in Slack and include Claude so they can plan a client renewal together. Their administrator, Yuki, wants to know what access Claude brings to that conversation.

Claude Tag defines this for group DMs. Access comes in bundles, and a group DM gets the bundles on two pages: the workspace's page and the **Slack** page, which covers every connected workspace and channel. Both pages are on the **Channels** tab under **Claude's access** at `claude.ai/admin-settings/claude-tag`.

If Yuki wants a bundle to be available in the group DM, she applies it to the workspace or to **Slack**, which an Owner or a Claude Tag admin can do. She should keep in mind that a workspace bundle also reaches all channels in that workspace, and a **Slack** bundle reaches every channel.